**Pilot plan: self-hosted Claude Managed Agents behind our model gateway**

*Goal.* Our model calls must go through our own model gateway. Needing your own choice of inference provider is one of the reasons to choose self-hosted Claude Managed Agents, in which we host the service (the API, the agent loop and the storage) as well as the sandboxes. Amazon Bedrock, Claude Models on Google Cloud (Google managed) and Microsoft Foundry are other possible providers.

*Step 1: access.* Ask our Anthropic account team for access to the download. Anyone who belongs to a Claude Console organization that already has access signs in to the Claude Console and switches to that organization instead.

*Step 2: assistance.* Unpack the release and have Claude read `operator-guide.md`, the guide for that version, from the archive. With that file read, Claude can help us configure and run the server and write the code that connects to it.

*Step 3: inference credential.* This is the credential that authenticates the server's model calls to the inference provider, and the server holds it. For this pilot, it is the token that our gateway accepts. It does not have to be a Claude API key, and if we later chose a cloud provider, that provider's credential could fill the same role.

*Step 4: brief the gateway's owners on the traffic.* Hosting the service ourselves puts agents, sessions and session history in our storage, yet every model call still hands the conversation to the inference provider. The server sends everything so far, with tool inputs and tool results, so command output from our sandboxes will reach the gateway.

*Step 5: first run.* Start a server and run one session.